# Postmortem: A Support Bot That Could Search Its Help Center but Not Fetch It

**Summary.** A support bot built on the Claude API used two server tools, web search and web fetch, which the API runs on the developer's behalf. Search returned help articles, but fetch never matched an article URL.

**Configuration at the time.** One list had been copied into both tool objects:

```json
[
  {
    "type": "web_search_20250305",
    "name": "web_search",
    "allowed_domains": ["example.com/help"]
  },
  {
    "type": "web_fetch_20250910",
    "name": "web_fetch",
    "allowed_domains": ["example.com/help"]
  }
]
```

**Cause.** The two tools read paths differently. Web search accepts a subpath and matches whatever follows it, so `example.com/help` covers `example.com/help/billing`. Web fetch compares the domain alone, and an entry containing a path can never match one of its URLs.

**Options considered.**

1. *Allow `example.com` for fetch and add `blocked_domains` for `api.example.com`.* This was dropped because a request may carry `allowed_domains` or `blocked_domains`, never both.
2. *Allow a partner's mirror of the articles.* This was dropped because the mirror was outside the allowed list that the organization had set in the Claude Console. Request-level entries must be a subset of that list, and anything outside it causes a validation error. A domain the organization blocks is refused with a `400` error naming the conflicting entries.
3. *Allow `example.com` for fetch.* This was adopted, written without `https://`, since entries omit the scheme.

**Accepted trade-off.** A parent domain includes its subdomains, so fetch can now reach `api.example.com` and `docs.example.com` too. Had the articles lived on `docs.example.com`, listing only that name would have excluded both `example.com` and `api.example.com`.